An organization on a Claude Team or seat-based Enterprise plan can decide that work stops when a seat's included usage runs out. In that arrangement, a member who hits the usage limit waits for the reset, with no option to continue in the meantime. An Owner or Primary Owner gets this behavior by disabling usage credits entirely.